How much needs to change decides which route to take when revising the setup of Anthropic's employment-legal plugin. A small correction needs only a direct edit to the plain text file at `~/.claude/plugins/config/claude-for-legal/employment-legal/CLAUDE.md`. Answering all the setup questions again calls for `/employment-legal:cold-start-interview --redo`. Confirming what is currently connected calls for `/employment-legal:cold-start-interview --check-integrations`. All three options are listed in the closing message of the plugin's `cold-start-interview` skill, found in the claude-for-legal GitHub repository.